**Q: I trusted a big `projects` folder a while ago, and now I'm working in one of its subfolders, which isn't a git repo. The project's own settings already approve its MCP servers, yet Claude Code still asks me about them. Is that a bug?**

No, that's the intended behavior. You're in an interactive terminal session, outside a git repository, in a subfolder of the folder you trusted, so only the parent is trusted. In that situation Claude Code asks you before it connects the servers listed in the project's `.mcp.json`, the file that defines a project's MCP servers. Approvals that the project grants in its own settings don't count here. A `claude -p` session in a never-trusted folder behaves differently and connects those servers without asking.